**Go: is `option.WithAPIKey` still an `X-Api-Key` header?**

*`option.WithAPIKey` sets `X-Api-Key`, yes? Same for the `aws`, `foundry`, `bedrock` configs?*

That was true of `option.WithAPIKey` before, but the Anthropic Go SDK for Claude API version `2026-10-21` sends the key as `Authorization: Bearer <key>`. The configs differ from one another:

| Where the key is set | Header |
|---|---|
| `option.WithAPIKey` or `ANTHROPIC_API_KEY` | Now `Authorization: Bearer` |
| `APIKey` in `aws.ClientConfig`, or `ANTHROPIC_AWS_API_KEY` | Now `Authorization: Bearer` |
| `APIKey` in `foundry.ClientConfig`, or `ANTHROPIC_FOUNDRY_API_KEY` | Still `X-Api-Key` |
| `APIKey` in `bedrock.MantleClientConfig` | Already a bearer token |

If a proxy or a piece of your own code reads `X-Api-Key` for the first two rows, change it to use `Authorization`.